A US patent used as prior art is pin-cited by column and line, a published application by paragraph, and non-patent literature (NPL) by page or figure. Evidence about an accused product is drawn from other materials: expert reports, deposition testimony, teardowns, source code, data sheets, manuals and documentation. Claude follows these conventions in the evidence-finding action of the Map step, as laid out in the patent workflow of `/claim-chart`, a skill in Anthropic's litigation-legal plugin.